Profiling is the step in Claude API cost optimization that establishes where a workload's tokens go. It can be done in two ways: measured with the Usage and Cost Analytics API, or estimated by reading the application's code. Measurement is the preferred route whenever the organization's access allows it, and reading the code is the fallback. Under both methods, the shape of the workload determines which cost levers pay off, not the list of levers that exist.